Programmatic tool calling does not move your tool implementations into Anthropic's sandbox. In this Claude API feature, Claude's Python runs in a code execution container (version `code_execution_20260120` or later) and calls your tools as functions, yet your application still produces every result. At the moment a tool function is called, execution pauses and the API sends back a `tool_use` block. Nothing further runs in the script until you provide the result for that block; the code then picks up where it stopped.